**Q: Must I send a version header when retrieving a federation issuer, and what value goes in it?**

For the Claude API's Get Federation Issuer endpoint (`GET /v1/organizations/federation_issuers/{federation_issuer_id}`), the `anthropic-version` header is an optional string. The endpoint accepts it but does not list it as required. Anthropic's reference example includes it with the value `2026-10-21`, which in curl looks like this:

```bash
-H 'anthropic-version: 2026-10-21'
```

Authentication is a different matter and is mandatory: the request must carry an OAuth access token with the `org:admin` scope, and an Admin API key will not be accepted in its place.